Sometimes scheduled agent work needs to be put on hold, for example while a team reworks the system prompt of the agent involved. Claude Managed Agents allows this: the resource that carries the schedule, called a scheduled deployment, can be paused. Deployments are also among the resource types that a team can declare as files and keep in sync using `ant apply`, available in `ant` CLI version 1.30.0 or later.